**Google Cloud offers Claude Fable 5.2 in a Google managed version and an Anthropic managed version. Do those two need different model IDs?**

No. Both versions of Claude Models on Google Cloud take the same ID, `claude-fable-5-2`. That plain string is also what you send on the Claude API, Microsoft Foundry, and Claude Platform on AWS.

Of the six platforms that offer Claude Fable 5.2, the exception is Amazon Bedrock (bedrock-runtime), where the ID is longer:

```text
Amazon Bedrock (bedrock-runtime):  global.anthropic.claude-fable-5-2
The other five platforms:          claude-fable-5-2
```

Take care with the two Amazon offerings. Claude Platform on AWS and Amazon Bedrock are listed as separate platforms, and only Bedrock adds the `global.anthropic.` prefix.